Hana maintains a shared HTTP client for a logistics company whose teams reach Claude through three routes: directly, through AWS, and through Google Cloud. She wants to know which headers can sit in the common layer and which must be set per route.

For Claude Managed Agents, the Send Events endpoint (`POST /v1/sessions/{session_id}/events`, which passes events such as user messages into a session) is in beta. Its examples for the Claude API, Claude Platform on AWS and Google Cloud (Anthropic managed) all carry the same version and beta pair:

```
anthropic-version: 2026-10-21
anthropic-beta: managed-agents-2026-04-01
```

Hana can therefore define those two values once and attach them to every Send Events call, whichever of the three platforms it targets. Credentials stay in the per-route code, since the examples use an API key, AWS SigV4 signing and a Google access token respectively.